**Claude Design: plans and default state**

Claude Design, the tool for creating designs, prototypes, and microsites through conversation with Claude, is available on five plans: Free, Pro, Max, Team, and Enterprise. The default differs between the two organizational plans. Team plans have it on by default. Enterprise plans get it on by default on October 15, 2026, and an Enterprise owner can turn it on ahead of that date.